**Do I need to export my documents in some special PDF flavor before Claude can read them through the API? I've had tools choke on ordinary files before.**

No special export is needed. Claude works with any standard PDF. The format requirement has one exclusion: the file can't be password-protected or encrypted. If a document is locked that way, you'll need a version without the password or encryption before sending it.

Format isn't the only check, though. The request still has to fit the size and page limits: 128 MB on the first-party Claude API (other platforms vary) and 600 pages per request, or 100 pages when the request's context window is under 1M tokens.